The `Me` context guide in the partner-built Common Room plugin, kept in Anthropic's knowledge-work-plugins repository, lists three uses for the context that `Me` provides. (`Me` is the Common Room object representing the currently authenticated user.) The first is scoping queries and respecting territory boundaries. The second is personalizing outreach and briefings. The third is inferring context for reasoning from the user's Persona in Common Room, such as AE, SDR, CSM or Manager.